**Claude Haiku 5.5 (`claude-haiku-5-5`)**

Claude Haiku 5.5 was added to Claude Code in version 2.1.293 on October 7, 2026, and became the default Haiku model on the Anthropic API. Its model ID is:

```
claude-haiku-5-5
```

The release gave it a context of 1M. Pricing was listed as $0.10/$0.50 per Mtok (million tokens), with a higher tier of $0.50/$2.50 applying to prompts over 100K.